**Continuing when a clustering request fails**

A failed API request for one entity type does not stop the pipeline in the Claude Cookbook knowledge graph guide. The names of that type are kept unmerged, each as `Cluster(canonical=n, aliases=[n])`, where a `Cluster` pairs a canonical name with its aliases. Whether clusters come from `claude-sonnet-5-5` via the guide's `resolve()` function or from this fallback, they feed `alias_to_canonical`, which looks up a canonical name by alias, and `canonical_info`, which records each canonical name's type and aliases. The trigger is `anthropic.APIError` from the Anthropic Python SDK.

```python
alias_to_canonical = {}
canonical_info = {}
for etype in ENTITY_TYPES:
    entities_of_type = [e for e in raw_entities if e["type"] == etype]
    if not entities_of_type:
        continue
    try:
        clusters = resolve(etype, entities_of_type)
    except anthropic.APIError as e:
        print(f"Resolve failed for {etype}: {e}; treating each name as its own cluster")
        clusters = [
            Cluster(canonical=n, aliases=[n]) for n in {x["name"] for x in entities_of_type}
        ]
    for cluster in clusters:
        canonical_info[cluster.canonical] = {"type": etype, "aliases": cluster.aliases}
        for alias in cluster.aliases:
            alias_to_canonical[alias] = cluster.canonical
```